A weather-alerts team asks Claude in Slack to inspect a private container image. Claude attaches its own bearer token to the registry call, and the registry at `ghcr.io` acts as if no token arrived. The team had recently added that host to Claude's permitted list.

That permission is an allow entry in a Claude Tag Bundle (Claude Tag API, beta, Claude Enterprise organizations only). Agent Proxy decrypts requests to an allow entry's hosts. For some Anthropic and GitHub hosts, `ghcr.io` among them, it also removes an `Authorization` header that Claude sets itself. A tool that depends on that header can fail even though the request is allowed through.

Before adding an allow entry for an Anthropic or GitHub host, the team should check whether any tool relies on an `Authorization` header supplied by Claude.